Templates, fonts, icons, images, boilerplate code and sample documents that get copied or modified share a trait: they end up in what Claude produces and are not intended for its context. Anthropic's plugin-dev toolkit keeps such files apart from a skill's documentation, so that Claude can put them to use without loading them. In a Claude Code plugin skill they belong in the optional `assets/` directory, as plugin-dev's skill-development skill describes it.